**Does my choice of model affect whether Anthropic keeps my Claude API conversations?**

It can. The default is that Anthropic does not retain conversation content, which means your prompts and Claude's outputs. The exception is the group of models that Anthropic designates as Covered Models. Those models require 30-day retention, unless your organization qualifies to use them with zero data retention. Before moving a Claude API workload to a different model, check two things: whether the new model is a Covered Model, and, if it is, whether your organization qualifies to use it with zero data retention. If it is covered and you don't qualify, the 30-day retention applies.